Anthropic's ap-processor skill, which handles accounts payable in the Small Business plugin, instructs Claude never to guess an invoice total it cannot read. Its bad example reports a Watsco total of USD 1,847.00 from a glare-washed photo where only "1,84" was visible. Its good example reads:

```
Watsco, invoice 40218 — total unreadable, glare across the amount block.
Vendor, date, and PO are clear. Send me the figure or a better photo and
this one's ready.
```

The skill's reason is that the extracted total feeds the coded entry, the payment run and the cash forecast.